# Troubleshooting Compliance API local session exports

These entries cover the Compliance API endpoints under `/v1/compliance/apps/sessions/local`, which Claude Enterprise organizations use to read sessions that ran on users' machines. A "walk" is one pass through a transcript's pages using the `page` parameter and the `next_page` cursor.

**A resumed export returns 400 Bad Request and says to restart.** Cursors on the messages endpoint stop working 24 hours after the walk's first page. Begin again with no `page` parameter. The new walk follows the current retention boundary, so calls that have aged out in the meantime are no longer included.

**A fresh cursor is rejected as invalid with a 400.** Check whether the session ID or the `order` value changed. A cursor is valid only for the session and sort order that produced it. One issued during the default oldest-first walk can't be used with `order=desc`.

**The exported transcript is missing messages.** The loop may be stopping when a page holds fewer than `limit` messages (default 100, maximum 1,000). Pages may close early on reaching the response size limit. The end signal is `next_page` equal to `null`.

**A request fails with 503.** One cause is unreadable tags, the labels such as cost codes that users can put on local Claude Code or Cowork sessions. If the API can't read them for one session, the whole request fails. Retry with backoff.

**`tags` comes back as `{}`.** Possible reasons include a latest call that was untagged or made in a claude.ai project, an organization that isn't eligible for tags, and an organization with a customer-managed encryption key.